The Zoom plugin's macOS Lifecycle Workflow reference, in Anthropic's `knowledge-work-plugins` repository, gives the core sequence of a Zoom Meeting SDK app on macOS as six ordered steps:

1. App startup and SDK initialization.
2. SDK auth callback success.
3. Join/start flow selection.
4. Meeting controller registration and in-meeting feature activation.
5. Leave/end handling.
6. SDK cleanup and process teardown.

The reference is part of the plugin's Meeting SDK skill.